# Lesson: two tool settings that follow from choosing Claude Fable 5.2

Changing an application's main model from Claude Fable 5.1 to Claude Fable 5.2 constrains two tools. One constraint turns on where requests run, and the other turns on which models are paired.

## Computer use turns on the platform

Claude Fable 5.2 returns a 400 error for the earlier `computer_20251124` tool unless the request goes through Amazon Bedrock. On the Claude API, Claude Platform on AWS, Google Cloud, and Microsoft Foundry, computer use has to be declared as the toolset, `computer_toolset_20260801`. Notice that Claude Platform on AWS and Amazon Bedrock are separate offerings, and the exception names only Amazon Bedrock.

## The advisor tool turns on the pairing

The advisor tool involves an executor model and an advisor, which has its own `model` setting. Upgrading the executor therefore means opening the advisor's configuration as well.

| Executor | Advisor `model` | Allowed? |
| --- | --- | --- |
| `claude-fable-5-2` | `claude-fable-5-2` | Yes |
| `claude-fable-5-2` | `claude-mythos-5-2` | Yes |
| `claude-fable-5-2` | `claude-fable-5-1` | No |
| `claude-fable-5-2` | A Claude Opus model | No |

Using the same model in both roles is valid. Claude Mythos 5.2 is available only to organizations verified through Anthropic's verification programs, so a team without that access sets the advisor to `claude-fable-5-2`.

## Check yourself

An agent on Microsoft Foundry declares `computer_20251124` and has a `claude-fable-5-1` advisor. Its executor moves to Claude Fable 5.2. What changes?

*Answer:* both settings. The agent declares `computer_toolset_20260801`, and its advisor's `model` becomes `claude-fable-5-2` or `claude-mythos-5-2`.